**Self-hosted environment for Claude Code cloud sessions: can a settings file restrict models there?**

It can. Cloud sessions that your organization routes to a self-hosted environment execute on your own compute instead of Anthropic-managed VMs, and they also read the managed settings file inside the runner image. An `availableModels` allowlist, the list of models users may select, can go in that file:

```json
{
  "availableModels": ["sonnet", "haiku"]
}
```

Being present in the image doesn't guarantee that the file takes effect, because Claude Code's rules for combining managed sources decide when it applies. Anthropic-hosted environments differ: managed settings files aren't delivered to them.